**`DISABLE_UPDATES` in Claude Code**

`DISABLE_UPDATES` is the stricter of Claude Code's two update-blocking variables. `DISABLE_AUTOUPDATER` turns off background updates, whereas `DISABLE_UPDATES` additionally blocks the `claude update` and `claude install` commands. You set it in place of `DISABLE_AUTOUPDATER`. It is meant for cases where you distribute Claude Code through your own channels and users must remain on the version you supply.